People working in Excel on an Android device, or in a perpetual or volume-licensed copy of Excel 2016 or 2019, cannot bring Claude into those versions of Excel. All of them are unsupported versions for Claude for Excel, the add-in that integrates Claude into spreadsheet work for Pro, Max, Team, and Enterprise plans. Excel on the web is one of the versions where the add-in does run.